# Troubleshooting: `config.budget_tokens` fails in the Python Agent SDK

**Symptom.** Code using the Python Agent SDK reads `msg.result` from a `ResultMessage` without trouble, but reading `config.budget_tokens` from a `ThinkingConfigEnabled` value raises an `AttributeError`.

**When it tends to appear.** The `max_thinking_tokens` field of `ClaudeAgentOptions` is deprecated, and `thinking` is its replacement. Code that used to handle a plain integer now handles a thinking configuration value, and it is easy to treat that value as an object.

**Cause.** The SDK defines its types in two ways:

- Classes decorated with `@dataclass` are real object instances at runtime and support attribute access. `ResultMessage`, `AgentDefinition` and `TextBlock` belong here. So does `SdkMcpTool`, the definition of an SDK MCP tool created with the `@tool` decorator, whose `name`, `description`, `input_schema`, `handler` and `annotations` fields are attributes.
- Classes defined with `TypedDict` are plain dicts at runtime. `ThinkingConfigEnabled`, `McpStdioServerConfig` and `SyncHookJSONOutput` are examples.

Construction hides the difference, because `ClassName(field=value)` is valid for both kinds. Only a dataclass returns something with attributes from that call.

**Fix.** Use key access for `TypedDict` values and attribute access for dataclasses:

```python
budget = config["budget_tokens"]   # ThinkingConfigEnabled is a TypedDict
text = msg.result                  # ResultMessage is a dataclass
```

**Related cleanup.** While replacing `max_thinking_tokens`, check for `debug_stderr`, which is deprecated too. `ClaudeAgentOptions` has a separate `stderr` field that takes a callback of type `Callable[[str], None]`.